The customer eligibility requirement in Enterprise Frontier Safeguards (EFS) for customer traffic (beta) applies in two cases. In the first, the offering is promptable (end users send Claude open-ended prompts and get open-ended output) and the platform, meaning the company serving Claude, holds the key and the safety data bucket. Every customer must then be eligible. In the second, a customer holds their own key and bucket. That customer must be eligible whether the offering is promptable or not.